Two families of identifiers appear when managing Claude in Slack from code. Slack's own IDs, such as `T01ABCD2EFG` for a workspace and `C05HJKL6MNP` for a channel, are for searching: they fill the `slack_workspace_id` and `slack_channel_id` filters on the channel list. Updates take the other family, which belongs to the Claude Tag API. A channel update needs an ID starting with `slch_`, and a workspace update needs one starting with `slws_`, obtained from List Slack Workspaces. Only Claude Enterprise organizations can use this beta API.